**What exact shape does a `user.message` event take in Claude Managed Agents? I was about to pass my prompt as a bare string.**

Wrap it in an event object. A `user.message` has `"type": "user.message"` and a `content` array of blocks, where a text block carries `"type": "text"` and your prompt in `text`. That object then goes inside the `events` list that you pass to `client.beta.sessions.events.send`. In the Python SDK (Managed Agents is a beta feature):

```python
client.beta.sessions.events.send(
    session.id,
    events=[
        {
            "type": "user.message",
            "content": [{"type": "text", "text": "Summarize the repo README"}],
        },
    ],
)
```

Note the two levels of lists: `events` holds events, and `content` holds blocks. If you plan to stream the reply, open the stream before this call.